# Design note: planning the tool layer of a Claude application

**Scope.** This note lists five decisions about tools and the Claude Cookbook (platform.claude.com/cookbook) recipe that informs each one.

**1. Discovery.** If the catalog may reach thousands of tools, plan for dynamic tool discovery, in which relevant tools are found as needed. "Tool search with embeddings" (November 2025) does this with semantic embeddings, numeric representations of meaning that allow a search by similarity.

**2. Invocation cost.** Programmatic tool calling, abbreviated PTC, lets Claude write code that calls the tools from within the code execution environment. The November 2025 recipe "Programmatic tool calling (PTC)" presents it as a way to cut latency and token consumption.

**3. Parallelism.** For calls that should happen in a single turn, "Encouraging parallel tool calls with a batch tool" (March 2025) offers a meta-pattern: a batch tool that encourages Claude to make parallel calls.

**4. Image detail.** When inputs include charts, documents, or diagrams with small features, consider a dedicated tool. "Giving Claude a zoom tool for reading fine image detail" (November 2025) supplies one that crops a region and magnifies it for closer analysis.

**5. Measurement.** "Tool evaluation" (September 2025) runs parallel agent evaluations on tools independently, driven by evaluation task files.

**Summary of the split.** Embedding search concerns which tools are found, PTC and the batch tool concern how calls are made, the zoom tool adds one specific capability, and the evaluation recipe tests the tools.